Sandbox-per-session, the self-hosted pattern in Claude Managed Agents (beta) that gives each session a fresh sandbox, has three setup options. With the Helm chart on Kubernetes, Anthropic's dispatcher claims work and starts a pod for each session on your cluster. With a spawn script, the `ant` CLI claims work and calls your script, which launches a sandbox on any platform. With the SDK poller, your own code both claims work and launches the sandbox.